**Is there an Anthropic course on getting Claude to call tools through the API?**

*I'm new to building on Claude and want something structured rather than scattered blog posts. Where do I learn tool calling?*

Claude Academy, at academy.claude.com, has a course named "Tool use with the Messages API". Its lessons are organized into five groups:

1. Reliable calls
2. Parallel and streamed tool calls
3. Tools Anthropic provides
4. Costs of tool-heavy requests
5. Quiz and next steps

The order starts with making calls dependable, moves to running them in parallel and streaming them, then turns to the tools that Anthropic supplies and to cost. The final group holds the course quiz, one last lesson and a completion badge.